Ngozi mentors junior developers and wants numbers small enough for a whiteboard to show why a search picks one passage over another, even when their vocabulary overlaps.

Claude Academy's "Building with the Claude API" course has such an example for retrieval-augmented generation (RAG). It uses an imaginary embedding model that returns two numbers: how much a text concerns medicine, and how much it concerns software engineering. The medical research chunk mentions a "bug" and normalizes to [0.944, 0.331]. The software engineering chunk mentions "infection vectors" and normalizes to [0.295, 0.955]. A query about what the software engineering department did this year embeds as [0.1, 0.89] and normalizes to [0.112, 0.993]. Its cosine similarity, where values close to 1 mean high similarity, is 0.983 with the software engineering chunk and 0.398 with the medical research chunk. The software engineering chunk is retrieved and goes into the prompt for Claude.